Whether a file changed since the last review decides what happens, on a later push, to a finding whose fix did not stand. A changed file means the finding gets another attempt at a fix. An unchanged file means no new attempt, and the earlier remarks remain in the comment. The agent in question is the patcher of the pull request review crew in anthropics/claude-quickstarts.